People on eligible Claude plans are sometimes given a way to get spent usage back without waiting for their limits to renew. The offer is occasional, and it doesn't always restore the same thing. One version refills the five-hour session limit, another refills the weekly usage limit, and a third gives back weekly usage spent on Fable models. Claude calls this offer a limit reset, and its types are named five-hour reset, weekly reset and Fable limit reset.